**Q: Same defect, shipped to two customers. Surely one combined notice from the Claude for Manufacturing NCR skill covers both?**

No. When a nonconformance affects multiple customers, the `ncr-writeup` skill, which writes nonconformance reports (NCRs) in Anthropic's Claude for Manufacturing plugin, produces separate containment entries and a separate notification for each customer. It never merges them. Its reference gives three reasons: the contractual clocks differ from customer to customer, the contacts differ, and one customer must not appear in another's notification. With two customers affected by one defect, you get two notifications, and each customer's parts are recorded in containment entries of their own.